`/litigation-legal:demand-draft`, a command of the litigation-legal plugin in anthropics/claude-for-legal, drafts a demand letter. It applies a privilege / FRE 408 (Federal Rule of Evidence 408) gate, outputs a .docx file, supplies a post-send checklist and offers to create a matter. A second command in the same plugin, `/litigation-legal:deposition-prep`, builds a deposition outline made up of documents, topics, impeachment and exhibits, all tied to the case theory.